**Q: We're sizing a Claude agent that drives a web browser. What fixed token overhead should we expect from declaring the tools?**

Browser use on the Claude API follows standard tool use pricing, and its overhead comes from the toolset `browser_toolset_20260801`. Declared with its default members, meaning the individual tools it bundles, it adds about 6,600 input tokens to a request. Claude Sonnet 5 sees about 6,670, and the other supported models see about 6,610. The member tool definitions and the tool use system prompt are both included in that count. Configuration shifts the number in either direction: turning on all four optional members adds about 880 tokens, and disabling members with `configs` lowers the total.